A policy manager finds the bracketed tags in his regulatory reports distracting. He asks to strip them out and, while he is at it, to lower the bar so that more items appear in the digest.

The customize skill in the regulatory-legal plugin of Anthropic's claude-for-legal repository treats these requests differently. It calls three things load-bearing and tells Claude not to remove them: `[verify]` tags on cited regulations, source attribution on feed pulls, and the `[review]` flag on gap triage.

The materiality threshold, which decides which regulatory changes surface, can be adjusted. However, the skill tells Claude to warn the user if the threshold is being lowered toward the point where the digest becomes noise. Through `/regulatory-legal:customize`, he can change the threshold, possibly with that warning, while the tags and attribution stay.